**Request fields in a message thread: three groups**

Message threads, a beta feature of the Claude Messages API (header `message-threads-2026-08-12`), let a client send a conversation once in a *create* request and then send only new messages in *continue* requests. Because the server holds part of the state, every request field follows one of three rules.

*Create-only fields* are `system` and `tools`. They travel once, on the create request, with whatever `cache_control` breakpoints they carry, and the thread remembers them. A continue request that contains either field, even with the value `null`, is rejected with a 400 error.

*Fixed fields* are sent on every request and must match the create request each time:

- `model`
- `tool_choice`
- `thinking`
- `mcp_servers`, except for each server's authorization token
- `context_management`
- `output_config`
- the `skills` inside `container`
- the top-level `cache_control`
- the set of betas in the `anthropic-beta` header

When one of these differs, the API answers with a 400 error coded `thread_fingerprint_mismatch`, and its message lists the offending fields.

*Free fields* may take a new value on any turn. They are `max_tokens`, `stop_sequences`, `stream`, `metadata`, `service_tier`, and the remaining fields that have no thread-specific rule. An agent can therefore stream one turn and not the next, or raise `max_tokens` for a long answer.

Two further rules complete the picture. First, the API keeps no record of MCP server URLs, MCP authorization tokens, or the container `id`. Any request that uses MCP servers or a container must include `mcp_servers` or `container` itself, and the token may be replaced between requests. Second, the `fallbacks` field, used for server-side fallback, is all or nothing: it goes on every request in the thread, or on none of them.